**Halfway through installing Claude Desktop on Ubuntu, `apt update` threw a repository error. Stop or keep going?**

That depends on which repository the error names. If `apt update` can't reach or verify a repository that you added for some other app, you can continue. If the error names `downloads.claude.ai`, start over from the first step: download and verify Anthropic's signing key, then register the repository again.

With Anthropic's apt repository registered, installing the Claude desktop app on Linux (beta) takes two commands, one to refresh the package lists and one to install the package:

```bash
sudo apt update
sudo apt install claude-desktop
```